**Server `name`: length, uniqueness, and roles**

`name` identifies a Model Context Protocol (MCP) server inside one Claude Managed Agents (beta) agent. It runs from 1 to 255 characters, and no other server of that agent may share it. The value has two jobs. It ties the server to its `mcp_toolset`, the `tools` entry that repeats it as `mcp_server_name`. It is also surfaced on MCP tool events in the session event stream.